`Authorization: Bearer $ANTHROPIC_API_KEY` is the replacement header for running a CLI sign-in cURL sample from the Claude Platform docs with a Developer API key.

```
Before: Authorization: Bearer $(ant auth print-credentials --access-token)
After:  Authorization: Bearer $ANTHROPIC_API_KEY
```

SDK samples, CLI samples and cURL samples that send `x-api-key` need no such edit, since they read `ANTHROPIC_API_KEY` once you set it. A key scoped to the organization adds a step for every Claude API sample: naming a workspace in the `anthropic-workspace-id` header.